**I'm new to this. Do engineers at investment firms use Claude for more than writing code, like testing and review?**

Yes. Anthropic's guide "The AI investment firm" says engineers work with Claude at each stage of the software lifecycle. Claude writes code and, alongside it, unit tests and smoke tests. It also reviews changes and checks them for security issues. The guide lists this as one of four main back-office use cases for engineering, data, and security teams, under the heading of working with Claude across the software lifecycle, so testing and review are part of the picture rather than extras.